**`Not logged in` with a temporary `CLAUDE_CONFIG_DIR`**

`Not logged in` is the failure a Claude Agent SDK run hits when `CLAUDE_CONFIG_DIR` points to a temp directory and sign-in relies on a claude.ai login or an `apiKeyHelper` in your user `settings.json`. Three fixes exist:

- Set `CLAUDE_CODE_OAUTH_TOKEN` in `env` to a long-lived token from `claude setup-token`, if you run the agent yourself under your own Claude subscription.
- Set `ANTHROPIC_API_KEY` in `env`.
- Copy your sign-in files, such as OAuth credentials or the user `settings.json` holding `apiKeyHelper`, from your usual config directory into the temp directory.